`output_tokens_details` sits under `usage` on a Claude Messages API response, and its `thinking_tokens` field gives the count of thinking tokens. Anthropic's Python effort sweep example tests the object before reading from it and uses 0 when it is empty. The output token count is read separately, from `response.usage.output_tokens`. Here `response` is the result of `client.messages.create`:

```python
details = response.usage.output_tokens_details
thinking = details.thinking_tokens if details else 0
output = response.usage.output_tokens
```